A film subtitling studio owns two Claude accounts and has marked the second as trusted by the first. Its agent's script uses the second account's key for several jobs, one of which kicks off an automated coding task.

In Claude Managed Agents (beta), the Claude API restricts calls from cloud sandboxes with `limited` networking partly by who owns the key. Any Claude organization other than the one running the session counts as "another organization", including a second one that the same company owns. Common ownership gives no exemption.

Trust does: access tokens and API keys from trusted organizations don't count as another organization's. The exception is a call that triggers a Claude Code routine, where the exemption does not hold. The studio should move that call out of the sandbox. Trust also does nothing for calls that fail with a key from any organization, such as deleting a memory store.